**Design note: one service, three platforms, and the lifetime of Claude Mythos 5.1**

*Context.* Our summarization service calls Claude Mythos 5.1, a model limited to organizations verified through Anthropic's verification programs, such as the Cyber Verification Program. We reach it through three platforms, and the identifier differs on each.

| Platform | Model ID |
| :---- | :---- |
| Claude API | `claude-mythos-5-1` |
| Amazon Bedrock | `anthropic.claude-mythos-5-1` |
| Amazon Bedrock (bedrock-runtime) | `global.anthropic.claude-mythos-5-1` |

*Naming.* We store one identifier per platform and do not build the strings by concatenation. Anyone editing that table should first read "Model IDs and versioning" at https://platform.claude.com/docs/en/about-claude/models/model-ids-and-versions. That Claude Platform page explains three things: how model IDs work, how aliases work and how pinned snapshots work.

*Lifecycle.* A model's lifecycle status describes where it stands between release and retirement. Claude Mythos 5.1 was released on September 1, 2026, and is listed as Active (verification required). Our reference for status is the "Model deprecations" page at https://platform.claude.com/docs/en/about-claude/model-deprecations. Because it lists every Claude model, one page covers Mythos 5.1 and any other Claude model that the service adopts later.

*Retirement.* Anthropic commits to retirement terms for its models and publishes those commitments on the same deprecations page. For Claude Mythos 5.1, retirement is not sooner than September 1, 2027. We treat that date as the earliest possible retirement and do not record it as a scheduled shutdown.

*Decision.* The service owner links both pages from the runbook and checks the deprecations page when planning each release. Claude Mythos 5.2 is the current Mythos model, so it is the candidate for our next evaluation.